**CLAUDE.md in the Claude Code Migration Kit**

CLAUDE.md is the operating manual in Anthropic's Claude Code Migration Kit (GitHub repository anthropics/code-migration-kit-with-claude-code). It addresses Claude Code sessions working inside the kit or inside a repository that has adopted it. The file lays out six steps for migrating a codebase from one language to another:

1. Create the map and the rules
2. Stress-test the rules
3. Translate everything
4. Compile
5. Run it
6. Match behavior

The prompts in `prompts/` run these steps. When a prompt exists for a step, Claude is told not to improvise a different process.